Details that an always-on agent must keep should be written to memory as the work proceeds, because both remedies for an overlong transcript discard information. An existing session brings back all of its messages and tool calls and keeps growing. Once it is too long, the developer can either begin a fresh session or replace the older part of the transcript with a summary. Anthropic's "Building always-on agents" calls the second remedy compaction.